**`iam/azure-key-vault-role.json`**

`azure-key-vault-role.json`, in the `iam/` directory of the self-hosted Claude Managed Agents archive, is the template for the role that lets the server use Azure Key Vault as its secret manager. Replace `SUBSCRIPTION_ID` in the file, create a custom role from it, and assign that role on the key vault to the identity that the server runs as. An Azure role applies to a whole key vault and not to a name prefix. The deployment therefore needs a key vault of its own, one that uses Azure role-based access control.